Each `anthropic_beta_claude_tag_bundle_target` resource needs a `removed` block of its own when Terraform stops managing a Claude Tag Slack channel. The resource attaches a Claude Tag Bundle, and destroying it detaches that Bundle. The channel's `removed` block does nothing for these attachments. For a resource labeled `runbooks`, the replacement is:

```hcl
removed {
  from = anthropic_beta_claude_tag_bundle_target.runbooks

  lifecycle {
    destroy = false
  }
}
```

Repeat this for every bundle target the channel has, then run `terraform apply`. The Claude Tag API that the provider calls is in beta, for Claude Enterprise organizations only.